According to the ad-manager skill in Anthropic's Small Business plugin, a channel is saturating when ad spend and cost per result are both rising, which means the audience is running out. The skill calls "It's working, spend more" the most expensive wrong call in paid ads. In its bad example, leads grew from 21 to 34 and doubling the budget was recommended, although the sample cost per lead had climbed from USD 43 to USD 54.